At the end of each day, an agronomist clicked the close button on her research app and assumed it had stopped. Then she noticed a small icon still sitting near the clock on her Windows taskbar.

In the Claude Science desktop app on Windows, closing the window doesn't stop the app. It keeps running and shows an icon in the notification area of the taskbar. That icon does two jobs. Clicking it reopens the window, so she didn't need to go back to the Start menu. Choosing **Quit Claude Science** from the icon's menu stops the app, which is the step she had been missing.

The standalone desktop app has closed, with access ending on December 16, 2026 (January 8, 2027 for Enterprise). It's no longer offered for download, and Claude Science is now in Claude.